**Q: I cloned a repo and now Claude Code prints `Screen reader mode is off: project settings can't turn it on` every launch. I don't use a screen reader. Is something broken?**

Nothing is broken, and you don't need to do anything. The project's settings asked for screen reader mode, and Claude Code ignores that request when it comes from project files.

You can silence the line in two ways. One is to add this to your user settings file:

```json
{
  "axScreenReader": false
}
```

The other is to remove the `axScreenReader` key and the `CLAUDE_AX_SCREEN_READER` variable from the project's settings files, `.claude/settings.json` and `.claude/settings.local.json`.